**I've always assumed AI-written reports come out as walls of plain text. Our board wants detail and our donors skim. Is a Claude impact report going to work for either group?**

That assumption doesn't match what Claude produces for this task. An impact report created by Claude is formatted with intentional typography, a cohesive color palette, professional data visualizations and a clear information hierarchy, so readers can see what matters most. Each section balances thorough data with a scannable layout: board members who want depth get enough detail, and donors who skim get enough visuals to grasp the results. You can state the design standard in your prompt, for example by asking for sophisticated design matching professional nonprofit reports.